**What comes back after an environment is updated**

A successful environment update in the Claude API answers with the environment resource itself, and one resource type covers cloud and self-hosted environments alike. The response carries `"type": "environment"` and an `id` such as `env_011CZkZ9X2dpNyB7HsEFoRfW`. Alongside them are `config`, `scope`, `name`, `description` and `metadata`, plus `created_at`, `updated_at` and `archived_at`. In the beta Update Environment method, this return value is named `BetaEnvironment`.